Whenever a knitter mentions a yarn brand that the pattern helper cannot look up, the app throws away the conversation and starts a fresh one with a longer site list. The developer built this workaround believing that the list was fixed at the start.

On Claude Managed Agents (beta, header `managed-agents-2026-04-01`), a restart is unnecessary. The `allowed_domains` list (the only hosts a tool can reach) or the `blocked_domains` list (hosts it cannot reach) can be changed on an existing session by updating the session's tools. The session must be idle for this, and the new lists apply to the rest of the session.

The app waits for `idle`, then updates the tools with the brand's hostname added. `web_search` and `web_fetch` carry separate lists, so it edits each one that needs the site. The API validates the update, including the limit of 64 domains per list.